An e-ink reading device streams chapter summaries into a fixed text area and resumes them when interrupted. Since retries on backup models were enabled, some streams overflow the area.

In server-side fallback, a Claude API beta, `max_tokens` applies per attempt and limits only that attempt's output. A stream that includes text from a refused attempt and then a fallback attempt can total more than the cap, so the device shouldn't size its display from `max_tokens` alone. The `service_tier` isn't per attempt: all attempts use the request's value.

Resumable Messages adds two rules. When a fallback runs on a resumed request, the fallback model starts the interrupted text again, so the device shouldn't simply append it. On a request that resumes after `max_tokens` or the server timeout, no fallback runs.